**I was told the Go SDK skips `ANTHROPIC_WEBHOOK_SIGNING_KEY` whenever an API key is in the environment. Still the case?**

Only in v1. That version of the Anthropic Go SDK read `ANTHROPIC_WEBHOOK_SIGNING_KEY` and `ANTHROPIC_CUSTOM_HEADERS` solely when neither the environment nor a profile on disk held a credential, so an exported `ANTHROPIC_API_KEY` kept both from taking effect. In v2, which uses API version `2026-10-21`, the two variables apply to every client that `anthropic.NewClient` builds, wherever its credential comes from. Before upgrading, check what your machines have in those variables, since values that v1 passed over will be applied under v2.